**`Couldn't send feedback (request timed out)` and `(couldn't reach the service)`**

In Claude Code, `(request timed out)` or `(couldn't reach the service)` placed straight after `Couldn't send feedback` calls for a retry. The `/feedback`, `/bug`, or `/share` dialog keeps the text you wrote, so send the report again without retyping it. When other requests are failing too, check the network connection. If sending keeps failing, file the report at github.com/anthropics/claude-code/issues, which is public, so leave out anything confidential.